**Q: Which missing inputs does the Claude for Manufacturing bid/no-bid recommendation have to disclose?**

Two are named. The bid/no-bid reference of the `customer-inquiry-intake` skill in Claude for Manufacturing lists them under the heading "Two degradations that must be stated, not silent". The first is having no capability profile, the record captured during `onboarding` of the plant's materials, processes, size envelope, demonstrated tolerance capability and certifications. The second is having no cost history, meaning no closed work orders showing what comparable jobs actually cost. In either case a recommendation is still produced, but the skill tells Claude to state the gap openly. Without the profile the recommendation is constraint-free, and without cost history it is scored on capability and dates alone.